**Our MCP server is moving to a new hostname. Can I patch the URL on existing vault credentials?**

You can't edit it in place. Claude Managed Agents (beta) identifies each vault credential by a key, and that key is immutable once the credential exists. For MCP credentials the key is `mcp_server_url`, the address that decides when the token gets injected. For `environment_variable` credentials it is `secret_name`, the name of the variable.

The migration is two steps for each affected credential: archive the one that points at the old hostname, and create a new credential with the new `mcp_server_url`. Secret fields such as `token` are write-only and never returned in API responses, so you need to supply the value again yourself. Renaming an environment variable follows the same archive-and-create path.